**Claude on Amazon Bedrock: governance and SDK**

Claude on Amazon Bedrock offers what Anthropic calls unified governance: customers apply their own policies, logging, and access controls. Developers call Claude through the Bedrock SDK, the software development kit for Amazon Bedrock, which Anthropic describes as familiar. Using that SDK, a team can integrate Claude into the AWS workflows it already runs.